**Q: Shell one-liner to see the claims in the JWT my workload sends for Claude Workload Identity Federation?**

Put the assertion, meaning the OIDC JWT from your identity provider, in `$JWT` and run:

```bash
jq -rR 'split(".")[1] | gsub("-";"+") | gsub("_";"/") | @base64d | fromjson' <<< "$JWT"
```

The command takes the token's payload segment, decodes it, and prints the claims as JSON. Compare the output with your federation issuer and rule: `iss` against `issuer_url`, `aud` against `audience`, `sub` against `subject_prefix`, and any claims named in the rule's `claims` map. The authentication history page in the Claude Console also shows inspected claims and usually makes this step unnecessary.